**We made a new CA after MCP tunnel setup (Claude Enterprise) refused the last one, and not for the 90-day reason. Can I just hand the new one to setup?**

Add the new CA to the tunnel first, and supply it afterwards. That order applies whenever `the CA that you supply is not usable` requires a new CA for any reason other than the CA being unable to issue a server certificate for its full 90 days.

A tunnel holds two CAs at most, so if no install uses the refused CA, have an Owner revoke it before the new one is added.

If this is your first install, repeat the **Your own CA** part of the Helm certificate setup or the Docker Compose certificate setup, using the new CA.